In early July 2026, Jamal, a freelance developer, was splitting a sprawling client repository into pieces because he feared it would not fit into one conversation. A friend mentioned a newer model with far more room, but Jamal's install did not offer it.

The model was Claude Sonnet 5. Claude Code 2.1.197 (June 30, 2026) introduced it as the default model in Claude Code, with a native 1M-token context window, the amount of text the model can hold at once. It launched with promotional pricing of $2/$10 per Mtok (million tokens) through August 31.

Access required updating to version 2.1.197, so Jamal's fix was to check his version and update:

```bash
claude --version
```

Version 2.1.207 (July 11, 2026) later changed Bedrock, Vertex and Claude Platform on AWS to default to Claude Opus 4.8.